Mei has just joined a travel company's marketing team and wants to ask Claude about the company's email campaigns. She isn't sure whether she can set up the link herself or has to ask someone first.

Connecting Campaign Monitor, the marketing platform for creating, sending and measuring campaigns, to Claude takes two steps by two roles. First, an administrator enables the connection under Settings > API & Integrations. After that, Mei signs in, and she does so on Campaign Monitor's own sign-in page. If she isn't an administrator, her first move is to ask one to enable the connection. Once connected, the plugin only sees what she can already see in Campaign Monitor.